An admin who creates a new environment for Claude Tag and changes nothing will find that its sessions can already reach certain package registries and developer hosts, which are listed in a documented set. That reach comes from the environment's network access level, one of the layers that allow outbound traffic from an Anthropic-hosted sandbox. To set the level, the admin opens admin settings (https://claude.ai/admin-settings) and goes to **Cloud environments**. The starting value is named **Limited access**.